**`client.messages()` versus `client.beta().messages()` in the Anthropic Java SDK**

*I'm just starting out and see both calls in sample code. Do they take the same types? How do I know what to import?*

They use different sets of types, each from its own package. `client.messages()` is the non-beta path to the Claude API and works with `com.anthropic.models.messages.*`, which includes `Message` and `StopReason`. `client.beta().messages()` is the beta path and works with `com.anthropic.models.beta.messages.*`, which includes `BetaMessage` and `BetaStopReason`.

Decide on the path first, based on whether the feature you need is on the beta endpoint, then import from the matching package. The MCP connector and context editing, for instance, use the beta path, while the memory tool uses the non-beta one.